**Q: What does `FATAL: no agent or environment ID` mean in the Linear bridge quickstart for Claude Managed Agents? I'm fairly sure I already ran the apply command.**

The bridge in anthropics/claude-quickstarts reads the agent and environment IDs from `claude-lock.json`, and this error means it couldn't get both. Either no `claude-lock.json` sits beside `package.json`, or the lockfile lacks one of the two IDs.

There are three ways to end up here. The command `ant apply agents environments` hasn't been run in this directory yet; it was run from another directory, so the lockfile was written there; or it stopped partway and recorded only one ID. Run it again from the bridge's directory and read any error it prints:

```bash
cd managed-agents/linear
ant apply agents environments
```